**Finding out what a role permits**

"What can someone with this role actually do?" a department head asks Gabriel, the IT administrator at a publishing house. Gabriel has the role's ID in his notes, but he would be guessing from its name.

The Anthropic TypeScript SDK has a dedicated beta method for this question. The permissions of an RBAC (role-based access control) role are a sub-resource of that role, reached through `client.beta.organization.rbacRoles.permissions.list`. Gabriel passes the role ID first and the request's parameters second:

```ts
const permissions = await client.beta.organization.rbacRoles.permissions.list(rbacRoleID, { ...params });
```

With `client` as the SDK client, this sends GET /v1/organizations/rbac_roles/{rbac_role_id}/permissions. The result type is `BetaRBACRolePermissionsPageCursor`. To compare two roles for the department head, Gabriel makes the call once with each role ID.